Priya, a backend developer, added a plugin to a settings file on Monday. By Tuesday it still wasn't doing anything in her terminal session, and she kept rereading the same JSON looking for a typo.

Claude Code turns an entry in `enabledPlugins`, the settings key listing which plugins should be on, into a usable plugin in three stages. First the plugin is declared, meaning a settings file names it. Next it is fetched, meaning Claude Code has its records and files on disk under `~/.claude/plugins/`. Finally it is loaded into the running session.

Priya's correct settings prove only the first stage. She should next look under `~/.claude/plugins/` to see whether the plugin was fetched, then ask whether her current session loaded it. Whenever a plugin behaves differently from what a settings file suggests, finding the stage it reached locates the problem.